"Eva is thinking..." appears next to a spinner while Anthropic's example Claude support app, written in Python with Streamlit, works on an answer. Inside the spinner block, the app reserves an empty slot, asks the bot for a reply and writes that reply into the slot as Markdown:

```python
with st.spinner("Eva is thinking..."):
    response_placeholder = st.empty()
    full_response = chatbot.process_user_input(user_msg)
    response_placeholder.markdown(full_response)
```

Here `user_msg` is the customer's text. The `chatbot` object was created earlier and given the app's session state with `chatbot = ChatBot(st.session_state)`.